To call Zoom AI Services Scribe, a developer builds request URLs on this base:

```
https://api.zoom.us/v2
```

For the authoritative definitions, two Zoom pages are listed as canonical. One is an OpenAPI JSON file, https://developers.zoom.us/api-hub/ai-services/methods/endpoints.json, and the other is a docs overview, https://developers.zoom.us/docs/ai-services/scribe/. These three addresses open the API reference bundled with the scribe skill of the Zoom plugin, which sits among the partner-built plugins in the knowledge-work-plugins repository that Anthropic publishes on GitHub.